**Q: A colleague told me that everything we send through the Anthropic API ends up as training data for Claude. That's just how it works, right?**

Your colleague is mistaken about the default. Anthropic does not use data sent via the Anthropic API for training. There is one exception: a customer may have an agreement with Anthropic that states otherwise, and in that case the agreement applies. If you want to be sure about your own organization, check whether it has such an agreement.

This statement belongs to Anthropic's guidance for commercial products, such as Claude for Work and the Anthropic API. The consumer products, Claude Free, Pro and Max, along with Claude Code used from accounts on those plans, have separate guidance.